The OKX-Global-ATK-Simple plugin in the Claude marketplace, a read-only connector to the OKX crypto exchange, lists eleven account tools: `account_get_asset_balance`, `account_get_balance`, `account_get_bills`, `account_get_bills_archive`, `account_get_config`, `account_get_max_avail_size`, `account_get_max_size`, `account_get_max_withdrawal`, `account_get_positions`, `account_get_positions_history` and `account_get_trade_fee`. Every one of these names begins with the prefix `account_get_`.